A fifth-grade teacher has put an area model on the first problem of a worksheet for students below grade level. He is tempted to add an array beside it, and perhaps a sentence frame as well, and he is unsure which additions help.

Anthropic's `k12-lesson-differentiation` skill gives Claude a rule for this in its math reference, under the cap of 1–2 embedded scaffolds per problem. Claude is told to pick a primary scaffold first. A second scaffold is added only if it contributes a genuinely different mode. If the second does the same cognitive work as the primary, it is dropped.

For the teacher, the test is a question to ask of each addition: does it bring a different mode of support, or does it repeat what the area model already does? If it repeats that work, it comes off the page.